# Annotated configuration: one Claude Opus 4.7 account, three workloads

A game studio calls Claude Opus 4.7 through the Messages API and keeps its effort values in one Python table. Effort, sent as `output_config.effort`, governs how many tokens the model spends on a response.

```python
EFFORT = {
    "build_fixing_agent": "xhigh",
    "design_doc_critique": "high",
    "patch_note_drafts": "medium",
}
```

**`build_fixing_agent`: `xhigh`.** Coding and agentic work on Claude Opus 4.7 should start here. The value has to travel in the request: with effort omitted the API uses `high`, and whatever value is passed replaces that default. On many Claude models the default doubles as the recommended starting level, but Claude Opus 4.7 and Claude Opus 4.8 are exceptions for this kind of work.

**`design_doc_critique`: `high`.** For most intelligence-sensitive workloads, `high` is the floor on Claude Opus 4.7.

**`patch_note_drafts`: `medium`.** The studio cares most about cost here, which is the case that `medium` serves on Claude Opus 4.7.

**No `max` entry.** On Claude Opus 4.7 that level is warranted only when evals reveal measurable headroom at `xhigh`, and the studio's evals have not shown any.

**If the studio adopts Claude Opus 4.8.** The Claude Opus 4.7 guidance applies to it too. The agent keeps its explicit `xhigh`, because the default is again `high`, and the critique job stays at `high`. The patch-note job may run at `medium` or `low` only after measurement shows that quality holds on the studio's evals. For the agent at `xhigh` (or `max`), a `max_tokens` of 64k tokens is a sensible first value on Claude Opus 4.8. It gives the model space to think and act across subagents and tool calls, and the studio tunes it from there.